An investor-relations coordinator is preparing a recap whose top story is a young startup with no icon in any library, and she does not want an empty gap beside its takeaway.

S&P Global's funding-digest skill has a Tier 2 fallback with 100% coverage. For companies not found in the `simple-icons` package, `generateInitialLogo` draws a logo with `sharp`:

```javascript
async function generateInitialLogo(companyName, outputPath) {
    const initial = companyName.charAt(0).toUpperCase();
    const svg = `
    <svg width="128" height="128" xmlns="http://www.w3.org/2000/svg">
        <circle cx="64" cy="64" r="64" fill="#BDBDBD"/>
        <text x="64" y="64" font-family="Arial, Helvetica, sans-serif"
              font-size="56" font-weight="bold" fill="#FFFFFF"
              text-anchor="middle" dominant-baseline="central">${initial}</text>
    </svg>`;
    await sharp(Buffer.from(svg)).png().toFile(outputPath);
}
```

The output is a 128×128 PNG showing a gray (`BDBDBD`) circle with the first character of the company's name in uppercase, bold white text. The skill notes that gray with white text is consistent with the slide's monochrome palette. Because it needs only a name, it works for her startup too.